A developer has built a useful agent on Claude Managed Agents, but only he uses it. His teammates work in monday.com and keep asking him to run it for them. monday's Bring Your Own Agent (BYOA) capability addresses this. BYOA makes it possible for Claude Managed Agents to join the monday platform. Once there, an agent that one person built can become a teammate the whole team can mention and assign work to. This follows monday's general design, in which colleagues give agents work through triggers and mentions. BYOA is one of four capabilities for using Claude inside monday described in claude.com's August 2026 article.